A project director reads a final report on designed binders and cannot tell whether a blank column means a test passed or was skipped, or what happened to candidates from earlier rounds. The binder-gauntlet skill in Anthropic's anthropics/life-sciences repository has two principles aimed at both gaps. "Not run ≠ passed" means anything that was not checked is listed as not checked, with the reason. "Reject in the open" means candidates dropped on the evidence remain part of the deliverable, each with the reason. To support the second, the skill tells Claude to keep a running "set aside, and why" log from the first selection round. That log becomes topic 8 of the validation dossier, the skill's written record of how checks steered the design campaign and what was left unchecked.